The front desk at a small print shop belongs to Anjali, who takes calls from new and returning customers all day. One caller needs to be entered for the first time, another has changed companies, and a third expects her to pull up his details while he waits. She asks whether Claude could help with this record keeping.

With the Zoho Bigin connector, listed in the Claude marketplace as Bigin by Zoho CRM, it can help, according to the listing. The connector is described as helping manage four kinds of items: contacts, companies, deals and pipelines. The listing also names creating, updating and retrieving customer records, along with searching and retrieving customer information. Anjali's three callers line up with those abilities: creating a record for the first, updating one for the second, and searching for and retrieving the information of the third.